Once training ends, `analyze_multiome` (scvi-tools skill's MultiVI reference, bio-research plugin) saves the model's latent representation in `mdata.obsm["X_MultiVI"]` and clusters cells on it by computing neighbors, a UMAP embedding and Leiden clusters.

```python
mdata.obsm["X_MultiVI"] = model.get_latent_representation()

sc.pp.neighbors(mdata, use_rep="X_MultiVI")
sc.tl.umap(mdata)
sc.tl.leiden(mdata)
```

The usage example that accompanies the function calls `analyze_multiome(adata_rna, adata_atac, batch_key="sample")` and then draws the embedding with `sc.pl.umap(mdata, color=['leiden', 'sample'])`.